**Q: Does the compliance activity feed log anything when the password manager option gets toggled?**

It does, as part of a settings activity. On the Claude API, `GET /v1/compliance/activities` returns `ClaudeOrganizationSettingsUpdated` activities, and their `updates` array can include an entry with `type` `password_manager_integration_enabled`. That entry means the organization's password manager integration setting was changed. You get the state on both sides of the change: `previous_value` for immediately before and `current_value` for immediately after.

```json
{
  "type": "password_manager_integration_enabled",
  "previous_value": false,
  "current_value": true
}
```

The schema types both fields as an optional boolean or null, so handle the cases where no boolean comes back.